A language tutoring app rewrites its instructions on every turn to insert the learner's current score. It also tidies up old messages in the chat before sending them again. The developer is moving the app to Claude Haiku 5.5 and passes the model's earlier reasoning back with each request.

Both habits conflict with how Claude Haiku 5.5 treats thinking blocks, the content blocks that carry its reasoning. A block stays valid only while everything sent before it is unchanged. That covers three things in a Messages API request: the `system` prompt, the `tools`, and every earlier message.

The conversation should therefore be append-only, meaning new turns go at the end and nothing earlier is edited. The developer fixes the `system` prompt and `tools` for the whole lesson, leaves old messages as they were sent, and places the updated score in the newest user message.